**Our district has a handful of teachers trying Claude for Teachers on their own. Is there a way to give it to all of them at once, and what would that cost us?**

Yes, there is. Anthropic announced that Claude for Teachers is now available to US K-12 schools and districts through an Enterprise offering, meaning an account set up at the level of the organization. With it, a school or a whole district can bring Claude for Teachers to every teacher. As for cost, the Enterprise offering is free, with one condition attached: it is free for qualifying organizations. The announcement covers K-12 schools and districts in the United States, and it shows a district application form used to verify a school district for Claude for Teachers.